**Q: Our API and token endpoint share one host. Can a Claude Tag authorization server connection handle that, maybe with `/graphql/*` as the path?**

It can, on one condition. An **Allowed API hosts** entry or wildcard may cover the token endpoint's host only when the endpoint's address has a folder of its own, like `/oauth2` in `https://auth.example.com/oauth2/token`. In that case, list the paths Claude may use under **Allowed API paths**.

Enter `/graphql`, not `/graphql/*`. A listed path already covers everything under it, and `*` isn't a wildcard in this field: it matches only a literal `*`. A path that overlaps the token endpoint's folder isn't allowed.